Talking to an agent, stopping it, and ruling on a pending tool call are the ways a person can step into a Claude Managed Agents session from a terminal. Each becomes an event: typed text submitted with Enter goes out as `user.message`, Esc halts the running agent through `user.interrupt`, and a reply to the "Allow tool call?" prompt is delivered as `user.tool_confirmation`. Anthropic's `ant` CLI does this translation in the terminal view of `ant beta:sessions connect <session-id>`.